An internal helpdesk agent has a large catalog of company tools and a lookup tool that finds the relevant ones for Claude. The lookup is slow, so the developer considers replying "still searching" first and sending the matches afterwards, as she already does for long account migrations.

Those migrations use async tools on the Claude Messages API: a running result, which is a `tool_result` with `status: "running"`, keeps the call open until a final result ends it. The lookup is different. It is a custom tool search, and its result contains `tool_reference` blocks. A call whose result has such blocks can't be async, even though the tool is custom. The application should let the search finish and then answer the call with one final result that contains only the `tool_reference` blocks, with no running result before it.